**When code execution can't reach an uploaded file in a Claude Office add-in**

A user can upload a file to a Claude Office add-in and still find that code execution has no access to it. This is the expected limit on file uploads when the add-in runs through an LLM gateway, Bedrock, Vertex AI or Microsoft Foundry, or under an organization that manages it from the Enterprise Admin Console. Skills remain available on that path, whether they are built in, supplied by the admin or uploaded by users. Both features, skills and file uploads, are supported on third-party platforms in Claude for M365.